Halfway through an afternoon of refactoring, Hana's language-tooling plugin is updated on disk, but its hook still runs the old script. She suspects that the update failed.

It succeeded. When a copied Claude Code plugin (one whose files Claude Code copied into its plugin cache) updates mid-session, four kinds of components keep using the previous version's path: hook commands, monitors, MCP servers, and LSP servers. The version names the plugin's cache directory, so the new version lives at a different path.

Hana can move most of them over from inside the session:

```
/reload-plugins
```

That command switches hooks, MCP servers, and LSP servers to the new path. Monitors are the exception. They stay on the previous version's path after a reload, and Hana has to restart the Claude Code session if her plugin includes one.